**Q: I'm new to this kind of product. When someone gives the Gambit Robotics device a recipe, what happens to it first?**

Anthropic's case study describes three stages at the start of a typical Gambit Robotics cooking session. Claude first reads the recipe from a photo, a URL or voice input and pulls out the ingredients, steps, times and temperatures. It then structures the recipe into prep steps, cooking steps and components such as protein, sauce and sides. From that structure it builds a live timeline of actions, namely add, stir, flip, reduce heat and remove, and it sequences those actions across burners.